**Q: Saw something called Keel in the Claude marketplace. What is it?**

Keel is a plugin for building and backtesting systematic trading strategies for Hyperliquid crypto perpetual futures, usually shortened to perps. Its page is claude.com/marketplace/plugins/keel, and its tagline there reads "Build & backtest Hyperliquid strategies." After you connect it to Claude, you describe a trading idea, and Claude assembles it from Keel's strategy components and runs a backtest, meaning a test of the strategy against past market data. Keel uses real Hyperliquid history for this. The plugin is for designing and measuring strategies: Claude cannot place orders or move money through it.